**`CLAUDE_CODE_SKIP_FAST_MODE_ORG_CHECK`**

`CLAUDE_CODE_SKIP_FAST_MODE_ORG_CHECK=1` fixes a false "disabled" report for fast mode in Claude Code sessions authenticated only with `ANTHROPIC_AUTH_TOKEN`, a bearer token such as one for an organization's LLM gateway. The fast mode availability check needs either a claude.ai login or an API key. A bearer token alone is neither, so Claude Code treats fast mode as disabled without sending the check, and `/fast` says `Fast mode has been disabled by your organization` even if the organization has it enabled.

```bash
export CLAUDE_CODE_SKIP_FAST_MODE_ORG_CHECK=1
```